The two-loops approach, also called loop-based, teaches the AI Fluency Framework as nested strategic and tactical processes. It is one of four teaching approaches in Claude Academy's course on teaching AI Fluency, alongside the linear, non-linear and focused approaches. Like the non-linear approach, it reflects real-world complexity and therefore benefits more experienced students.